Years of refereeing have taught a journal editor that an argument can look complete and still hide a gap. She asks what stops an automated prover from declaring victory on the first convincing write-up.

In the siege skill of Anthropic's math-proof plugin for Claude Code, a claimed result gets checked twice. When a worker's answer holds a complete written proof or disproof of the goal, two more workers check that exact text line by line. Once both pass it, the judge (the subagent that directs the rounds) either concludes or raises the goal to a more significant statement.

The setting `MIN_ROUNDS` limits early endings. Before round `MIN_ROUNDS`, a complete proof or disproof that has passed both line-by-line checks is the only way for the judge to conclude.